A contributor who wants a standalone `ant` binary, instead of building and running the Claude Platform CLI from source through `scripts/run`, has a separate script for the job in anthropics/anthropic-cli. Once it has run, the `ant` binary sits in the root directory of the repository. That script is `./scripts/build`:

```sh
$ ./scripts/build
```